**Q: Can Claude see why my CI failed?**

It can, under one condition. In Claude Code Action, Claude is able to access GitHub Actions workflow runs, job logs and test results on the pull request where it is tagged, but only when the `actions: read` permission is configured. With that permission in place, tagging Claude on a pull request with a failing job gives it the logs and test output to look at. The access is described for the pull request on which Claude was tagged. The action's documentation covers the setup under the heading "Additional Permissions for CI/CD Integration".